A developer who already has a native Linux desktop application, for instance one written with Qt or GTK, may want to embed the Zoom Video SDK for Linux inside that existing interface. The Zoom plugin for Claude, which helps plan, build and debug Zoom integrations, has a pattern for this case. It sits among the Linux examples of the plugin's video-sdk skill, under `partner-built/zoom-plugin` in the GitHub repository anthropics/knowledge-work-plugins, and its title is Qt/GTK Integration (Linux).